**Two `thinking_dropped` reasons that aren't yours to fix**

`thinking_dropped` entries in the Claude API's `input_transformations` array (beta header `thinking-binding-controls-2026-08-01`) don't always signal a bug in your code:

- `model_binding_mismatch`: the current model can't read blocks from the model that produced this thinking block. Keep sending the whole conversation.
- `organization_binding_mismatch`: another account produced the block, so the API dropped it.

Neither needs a fix from you, unlike `prefix_binding_mismatch`, which means content before the block changed.